# Questions About the End of a Managed Agents Workflow Run

These answers cover Claude Managed Agents (beta, header `managed-agents-2026-04-01`), where a workflow run is the background execution of a multi-agent program that the session's agent wrote.

**What can end a run?**
A running run ends when the workflow completes, when the agent stops it, on failure, when its lifetime passes, or when the session is archived. An idle (paused) run can end without resuming, for example through an agent stop or an archive.

**Can I tell an agent stop from an archive?**
The `workflow_run.status_ended` event won't distinguish them. Both give `{"type": "stopped"}` as the `result`, and your code shouldn't assume that the list of causes stops at those two.

**What happens to a phase in progress?**
A phase is a named stage of the run. If one is open when the run ends, the ending closes it and `workflow_run.phase_ended` is sent before `workflow_run.status_ended`. The event is the same one sent when the workflow leaves a phase normally, so it isn't evidence that the phase's work completed.

**Will the agent always report back?**
The agent normally gets a turn to read how the run ended, with these exceptions:

- At the session's budget, or while the primary thread waits on your client, the turn comes later.
- After an interrupt, the turn might not come. Send a `user.message`, or read `result` yourself.
- After an archive or termination, there is no such turn.

**Does a pending call to my client always delay the agent?**
With async tools, the agent can read how a run ended while a call is still waiting on your client.